A skill's `resources` array MUST be complete under SEP-2640, the Final MCP Skills Extension proposal created 2026-04-23. It lists each file of the skill exactly once. One item matches the entry's top-level `uri` and carries the digest and size of `SKILL.md` itself. Every listed `uri` MUST be either that `SKILL.md` or a file inside the skill's directory.

```json
"uri": "skill://acme/billing/refunds/SKILL.md",
"resources": [
  {
    "uri": "skill://acme/billing/refunds/SKILL.md",
    "digest": "sha256:b2c3d4e5...",
    "size": 3871
  },
  {
    "uri": "skill://acme/billing/refunds/examples/email.md",
    "digest": "sha256:c3d4e5f6...",
    "size": 962
  }
]
```